**`data` in an MCP log notification**

`data` is the required field of `LoggingMessageNotificationParams` that holds what a Model Context Protocol (MCP) server is logging in a `notifications/message` notification. Its type is `unknown`, and any JSON serializable type is allowed, for example a string message or an object. The notification that carries it is deprecated as of protocol version 2026-07-28. Here `data` is an object with a nested `details` object:

```json
{
  "level": "error",
  "data": {
    "error": "Connection failed",
    "details": { "host": "localhost", "port": 5432 }
  }
}
```